A prompt such as "Can you fix the syntax error in my code?", sent with a file-editing tool definition, starts an exchange between Claude and the application. Claude asks to look with `view`, and the application supplies the contents. Claude might then request a change through `str_replace` or `insert`, which the application performs and reports back. A full explanation of findings and changes comes last. Counting the opening request, these are the six steps of the Messages API text editor tool workflow.